When an outside system needs to send data into Celigo integrations, or ask them for data, in a synchronous exchange, the Celigo platform provides custom HTTP endpoints for the job and calls them Celigo APIs. Setting up such an endpoint, or proxying an authenticated request, is among the tasks covered by one skill in the Celigo plugin in the Claude marketplace. That skill is named building-apis.